# Design note: why org-plugins must be writable only by administrators

Claude Desktop on 3P loads organization plugins from a system-wide folder named `org-plugins/`. Whenever that folder exists, Claude Desktop regards it as a source that an admin provisioned. The file permissions have to match that assumption, so creating or modifying the folder should be limited to administrators.

**What the trust allows.** A directory plugin can declare local MCP servers, which are programs started on the device. Claude Desktop launches them even when the `isLocalDevMcpEnabled` setting is `false`. The exception is servers bundled as desktop extensions in `.mcpb` and `.dxt` files. Turning that setting off therefore doesn't stop the local servers that a directory plugin lists with a `command` in its `.mcp.json`.

**How platforms enforce it.** On Windows, Claude Desktop reads the folder from `Program Files` and not from `ProgramData`, so that only administrators can create or change it. On macOS, assign `root` as owner of the directory, of everything within it, and of the `Claude` folder one level up, and deny write access to group and others on all of them.

**Where symlinks extend the boundary.** A plugin's folder may itself be a symlink, and Claude Desktop follows it. The target, what it contains, and the folders above it then need equal protection. Links within a plugin behave differently: Claude Desktop skips any that lead outside the plugin.

**What stays out of the folder's control.** A plugin's `.mcp.json` can't carry a `toolPolicy`. Tool permissions for its servers are set in the organization's managed configuration.